**Scoring a variant left over from an earlier run**

After a partial batch or a re-run, the document for a design variant may already exist, in which case it gets measured instead of being built a second time. In the claude-for-manufacturing plugin, `trade-study-report` gives that option the same scoring treatment as one marked `generated`, but it must mention the reuse. The `document_ref` field on the row points to the document that was already there. The plugin's variant manifest contract labels these rows `status: reused_existing`.